**Q: We're a listed company. What basic details will the corporate-legal setup interview want from us, and how long does that part take?**

In Anthropic's claude-for-legal repository, the corporate-legal plugin is set up with `/corporate-legal:cold-start-interview`, a skill that asks questions only for the practice areas, or modules, that apply to you. The Public Company module is labeled Part 2P, runs only when that module is active, and takes 3–4 minutes. It opens with three questions: which exchange you're on (NYSE, Nasdaq or other), when your fiscal year ends, and whether your filer status is large accelerated, accelerated or non-accelerated. Your answers are written under the `## Public Company` heading in the plugin config file.